A vice president messages Darnell, a site reliability engineer, asking for a quick rundown of the payment incident. She does not want logs or a chat transcript; she wants to know what broke, who was affected, how it unfolded and where things stand.

Darnell can turn to `brief`, part of the Rootly plugin for Claude, the incident-management plugin in the Claude marketplace. `brief` generates a concise stakeholder brief for an incident in the form of an executive summary. That summary holds the key details, the impact, the timeline and the current status, which match the four things the vice president asked for. Darnell runs it on the payment incident and has a short summary suited to someone outside the response team.